`/law-student:bar-prep-questions`, a skill in Anthropic's claude-for-legal law-student plugin, tells Claude never to state a legal rule it is unsure of without flagging it. A doubtful rule is marked `[UNCERTAIN]` or `[VERIFY]`, and the student should check that rule against their prep course before relying on the question. The skill gives its reason directly: "A wrong rule I state confidently is a worse study session than one I skip."